The claude-md-improver skill, part of Anthropic's claude-md-management plugin, says that one-off fixes do not belong in a project's CLAUDE.md file. Its update guidelines give this line as the example to avoid:

```markdown
We fixed a bug in commit abc123 where the login button didn't work.
```

The verdict attached to it is brief: "Won't recur; clutters the file."